# Account manager's playbook: talking to an EFS applicant

When Anthropic has told a platform that its customers apply directly for Enterprise Frontier Safeguards (EFS), several technical steps depend on answers that only the customer can give. Ask these questions in order.

**"Do you serve Claude to your own customers?"** A yes means that engineering uses two user profiles. For a customer with no user profile yet, engineering creates one with `access_type` set to `application`. Java and PHP spell the field `accessType`, C# and Go spell it `AccessType`, and the CLI flag is `--access-type`.

**"Have you already linked the user profile for your internal use?"** Send every applicant "Apply from a vendor's link". If the customer says the link is already made, skip the enrollment link. Otherwise continue to the next question.

**"Are you ready to enroll?"** The enrollment link for the user profile is created when the customer is ready.

**"Have you accepted the EFS terms in the Verification Portal?"** Engineering retrieves the user profile on a schedule and reads the `storage`, `cmek` and `human_review_exemption` features. All three turn `active` only after two events: Anthropic's approval and the customer's acceptance of the terms in that portal. Setting up the customer's bucket and key follows.

**"Where does your application stand?"** Ask this directly, because the retrieved user profile might not show that Anthropic declined the application. Features that aren't `active` can't tell you whether the customer is still waiting or has been turned down.